# How to put Claude Code's self-started processes behind a launcher

These steps route the processes that Claude Code starts from its own binary through a launcher, a script your organization requires in front of every process. They have no effect on Windows, where Claude Code ignores the variable.

**1. Check the version.** `CLAUDE_CODE_PROCESS_WRAPPER` needs Claude Code v2.1.208 or later. Older releases ignore it and start everything unwrapped. The equivalent `processWrapper` settings key needs v2.1.210 or later, and older releases skip it as an unknown key without reporting an error.

**2. Write the script.** Save it at an absolute path such as `/opt/corp/launcher`:

```bash
#!/bin/sh
# Enter the sandbox, apply network controls, or inject credentials here.
exec "$@"
```

Claude Code passes its full command as the arguments, and the final `exec "$@"` replaces the script with Claude Code. Run `chmod +x` on the file.

**3. Undo any symlink swap.** If your launcher currently sits in place of the `~/.local/bin/claude` symlink, restore the original in this same change. Left in place, it makes the first wrapped session start the background service through both launchers at once. It also leaves the installation externally managed: `/doctor` flags it, auto-update doesn't touch the file, and old versions aren't cleaned up until the installer manages that path again.

**4. Add the variable to an `env` block.** Use `~/.claude/settings.json` for one machine, or managed settings for the whole organization:

```json
{
  "env": {
    "CLAUDE_CODE_PROCESS_WRAPPER": "/opt/corp/launcher"
  }
}
```

Exporting it in a shell won't do, because the detached background service starts on demand, outlives the shell and never re-reads shell profiles.

**5. Restart and verify.** Run `claude daemon stop --any`, restart open sessions, then check the Self-exec entry in `/status` to confirm that the running version applies the launcher.